Finding a project's ID is one step in tagging a claude.ai project with Claude Enterprise project tags (beta), and the Analytics API is one place to get those IDs. Decide whether you will use it before the primary owner creates your Enterprise Admin API key, because the key's scopes can't be extended later. If the Analytics API is part of the plan, ask for the `read:analytics` scope at creation time.